A developer at a travel-insurance quoting tool requests Claude costs with `limit=100` and allocates a table of exactly 100 lines. After she adds a split by token type, a single page holds more than 100 rows and the table overflows.

On the beta Usage and Cost Analytics endpoints of Claude Platform (`GET /v1/organizations/analytics/usage` and `/cost`), `limit` counts rows. It defaults to 20 and can go up to 1,000. There is one exception: when `/cost` is split by `cost_type` or `token_type`, the extra rows that the split adds don't count toward `limit`. A page of split cost data can therefore be longer than the number requested.

Her table should be sized from the length of `data` in the response. Any request that leaves `limit` out gets the default of 20, so results beyond that need a higher `limit` or further pages.